**Feature support on the Google Cloud offerings**

Each of Claude Models on Google Cloud (Anthropic managed) and Claude Models on Google Cloud (Google managed) has its own documentation page, with its own section on feature support. For a single feature there is a direct check: find the feature's page in the Features overview and read **Availability**, which names each offering that supports it.